**`${CLAUDE_PLUGIN_ROOT}` in Git Bash hooks on Windows**

`${CLAUDE_PLUGIN_ROOT}` is the variable for writing paths inside a Claude Code plugin. On Windows, a plugin hook that runs through Git Bash receives it with forward slashes, as `C:/Users/you/...` instead of `C:\Users\you\...`. Shell-form hooks take this route by default when Git Bash is installed. Claude Code picks forward slashes so that Bash doesn't interpret backslashes as escapes. Bash builtins, MSYS tools, and native Windows binaries all accept the forward-slash form, but a script written to expect backslashes breaks.